"Set it and forget it" is the pitfall that Nicole Judson, Influencer Marketing Manager at Miro, told teams new to Claude Cowork to avoid. She explained in Anthropic's Q&A that the output is only as good as the context you give it. Getting that context right, she added, takes some iteration. The warning came alongside her other advice on starting with a dreaded task and involving the workflow's users in setup.